**Why an action carrying an injected secret may stop running**

A command or request that had a secret inserted into one of its flags, headers, or URLs may fail to run in Claude Code starting February 16, 2027. The case to look for is a session in auto mode, under server-side classifier review, with a hook that adds the secret to the action. Server-side review means the server, rather than Claude Code's own classifier requests, checks the actions that auto mode sends for review.